**Semantic meeting search in the Zoom plugin for Claude**

When Claude looks up meetings by content through Zoom's MCP server, the lookup is not a simple filter over metadata; Zoom's AI Companion retrieval does the work. For questions about what shape a response takes or how scopes behave, the authority is the live MCP server itself. Both points come from the `zoom-mcp` skill of the partner-built Zoom plugin (Anthropic's knowledge-work-plugins repository), and the tool they describe is `search_meetings`.